A newly hired IT lead at a state transportation department has been asked to draw a chart showing who controls what in the agency's Claude setup, and she is unsure where the budget office's staff and the engineering staff each belong. Claude for Government arranges a deployment in three layers. At the top is the tenant, which is the agency's whole deployment. Inside the tenant sit organizations, and each organization contains its own users, seats, and settings.

Responsibility follows the same layers. Tenant administrators look after the tenant, while an owner looks after that owner's organization. Her chart therefore shows one tenant run by tenant administrators. If the budget office and engineering are separate organizations, each appears as its own box beneath the tenant, with its owners, users, seats, and settings inside.